A presentation specialist at a bank spends her evenings catching small layout errors, such as a legend sitting on top of a chart. She wants to know what the fsi-strip-profile skill, in the investment-banking plugin of Anthropic's anthropics/financial-services repository, checks when it builds strip profiles, the quadrant-based company profiles for pitch books. The skill requires a visual review of each rendered slide image covering four things: text overlap, text cutoff, charts staying inside their containers with all axis labels visible, and content staying within its own quadrant. On every page Claude must also look for table rows colliding with text below, x-axis labels cut off at the bottom, long bullets wrapping into adjacent content, titles or legends overlapping other elements, and footer/source text colliding with the main content.